The "Retrieval Augmented Generation" module, whose name is abbreviated RAG, is part of the Claude Academy course "Claude with Amazon Bedrock". It covers text chunking strategies and text embeddings, then the full RAG flow and how to implement it. The lessons after that treat BM25 lexical search, a multi-search RAG pipeline, reranking results and contextual retrieval. The module follows Tool use in the course outline.